While test runs of a draft skill proceed in the background, the waiting time goes toward quantitative evals, the measurable checks on how well the skill did. Claude writes them when there are none; when there are some, it either keeps them unchanged or adjusts them if a change seems needed. The user then gets an explanation of whichever evals apply, new or pre-existing. This instruction comes from the `skill-creator` skill in Anthropic's anthropics/claude-plugins-official GitHub repository.